Profile editing in the `ant` CLI for the Claude API reaches further than the workspace and organization IDs. A profile, the record that `ant` keeps for each sign-in, also has an editable scope, client ID, base URL and Console URL. Their key names are `scope`, `client_id`, `base_url` and `console_url`. All four are written with `ant profile set`, which takes the key and the value as positional arguments and the profile name through `--profile`.